Learners cramming for a driving theory test fire off question after question, and the tutoring app resends the same long rules chapter with each one. The developer wants quicker, cheaper repeats without giving up the rule references under each answer.

The chapter already reaches the Claude API as a `search_result` block, the content type for citable developer text. Prompt caching works on that block directly. Adding `cache_control` next to `citations` caches the result for reuse across requests:

```json
{
  "type": "search_result",
  "source": "https://example.com/rules/junctions",
  "title": "Road Rules: Junctions",
  "content": [{ "type": "text", "text": "..." }],
  "citations": { "enabled": true },
  "cache_control": { "type": "ephemeral" }
}
```

The two fields are siblings on the same block, so the chapter is both cached and citable. Repeated requests get lower cost and latency. Prompt caching's minimum cacheable lengths and other requirements still apply, and the price of a cache read differs by model.